**Q: Beginner question, sorry! I keep seeing "adaptive thinking" and "extended thinking" in Claude discussions. Are those two names for one feature?**

They are different modes, and the difference is who decides the amount of thinking. With adaptive thinking, the Claude model itself chooses how much to think, and you influence that choice through the effort parameter. Extended thinking is the manual mode found on earlier Claude models, where the developer sets `budget_tokens`.

In the current lineup, Claude Fable 5.2, Claude Mythos 5.2, Claude Opus 5.6 and Claude Sonnet 5.6 have adaptive thinking that is always on, and Claude Haiku 5.5 has adaptive thinking as well. A tutorial built around `budget_tokens` is describing extended thinking on an earlier model.